**The worker's bash tool on macOS**

The bash tool of the `ant` worker, which executes tool calls for Claude Managed Agents self-hosted sandboxes (beta), runs the system shell at `/bin/bash` on macOS. That shell is Bash 3.2. A newer Bash installed through Homebrew has no effect on which version the tool uses. macOS hosts carry a second condition: before sessions can use memory stores there, the host must be prepared for them.